**Q: We ship our Zoom Meeting SDK desktop app for Windows next week. What should I verify before release?**

The Zoom plugin in Anthropic's knowledge-work-plugins repository gives this deployment checklist, based on Zoom Windows Meeting SDK v6.7.2.26830:

1. Copy the SDK DLLs from `\bin` to your app directory.
2. Copy the Microsoft Visual C++ (VC++) runtime DLLs for your architecture.
3. For x64 and ARM64, remove the `bin/aomhost` directory.
4. For x86, copy the runtime DLLs to both `bin` and `bin/aomhost`.
5. Exclude the protected SDK files, such as `CptShare.dll` and `aomhost64.exe`, from code signing.
6. Test on a clean machine without Visual Studio installed.
7. Include this command, run with administrator privileges, in your upgrade process:

```cmd
cptinstall.exe -uninstall
```